**Q: Our admin accepted the ZDR terms two minutes ago and enrollment link creation still returns `404`. Is something broken?**

A: Possibly not, because access can take a few minutes. First make sure the user profile ID is right. Then check two things on Claude Platform: that the terms accepted were the Platform Zero Data Retention terms, and that the organization creating the link is set to **Customer use** in the Verification Portal. If both are in order and the `404` continues, ask your Anthropic account team. The enrollment link is what your end customer uses to apply to Anthropic for zero data retention (ZDR).